# The Beta Header and the Data Terms of Threshold Compaction

Two questions come up before a developer turns on threshold compaction in the Claude Messages API: how access is granted, and how the data is handled. Threshold compaction lets the API summarize older parts of a conversation automatically, partway through an ordinary request, once input tokens reach a threshold that the developer sets.

## Access through a header

Some capabilities reach developers before they join the standard API. Beta headers are the mechanism for that early access: they unlock experimental features and new model capabilities. Threshold compaction is in beta, and its header is `compact-2026-01-12`, which is required on the Messages API. The header resembles another identifier, `compact_20260112`, but the two have separate jobs. The hyphenated value is the beta header. The value with the underscore names the edit that goes in `context_management.edits` to opt a request in.

## Where the summary goes

The summary is produced on the server, but the results travel statelessly. The API returns them in its response, and they make the round trip by way of that response.

## Two eligibility answers

Data handling is stated separately for zero data retention (ZDR) and for HIPAA, and the answers differ:

| Program | Threshold compaction |
| --- | --- |
| Zero data retention | Eligible, with restrictions for Covered Models |
| HIPAA | Not eligible |

The ZDR answer is conditional, because restrictions apply to the group of models designated Covered Models. ZDR eligibility also does not carry over to HIPAA, where the status is simply not eligible.

## Scope

Both answers attach to one endpoint used in one way: `/v1/messages` with `context_management`.